Outbound web identity federation is a prerequisite for Claude Platform on AWS. It has to be enabled once for each AWS account that has not used the platform, and this must happen before the first request. Until it is on, every request fails with a federation error. The step is a migration pitfall for teams coming from Amazon Bedrock, since Bedrock has no such requirement.